Short analyses show up correctly in a genomics institute's log of database lookups made from Claude Science, but lookups from long notebook-style scripts vanish. Claude Science calls connectors (MCP servers) from code run through its `repl` tool, and the Compliance API's local session messages endpoint cuts that code at 10,000 bytes by default, sometimes before the connector call appears.

Request the server maximum for tool inputs, about 1 MiB for each string:

```bash
curl --fail-with-body -sS \
  "https://api.anthropic.com/v1/compliance/apps/sessions/local/clls_01HxKpLmNoPqRsTuVwXyZaBc/messages?tool_use_input_max_bytes=-1" \
  -H "x-api-key: $ANTHROPIC_COMPLIANCE_ACCESS_KEY" \
  -H "anthropic-version: 2026-10-21"
```

One gap remains. What the connector returned is visible in the matching `tool_result` only where the code printed it, so a call can appear without its output. The endpoint is limited to Claude Enterprise organizations, and coverage of some products is in beta.